Sunniva does data engineering for a wind-farm operator and uses Claude through Google Cloud (Anthropic managed). She has been pasting access tokens into her commands by hand whenever she looks up a credential stored in a vault, and she wants to skip that step.

The curl example for the beta Retrieve a Credential endpoint fetches the token inline with `gcloud auth application-default print-access-token` and sends it as a bearer token:

```bash
curl https://claude.googleapis.com/v1/projects/$ANTHROPIC_GOOGLE_CLOUD_PROJECT/locations/global/workspaces/$ANTHROPIC_GOOGLE_CLOUD_WORKSPACE_ID/invoke/v1/vaults/$VAULT_ID/credentials/$CREDENTIAL_ID \
    -H 'anthropic-version: 2026-10-21' \
    -H 'anthropic-beta: managed-agents-2026-04-01' \
    -H "Authorization: Bearer $(gcloud auth application-default print-access-token)"
```

The shell runs the `gcloud` command and places its output in the `Authorization` header. Two more headers accompany it, `anthropic-version: 2026-10-21` and `anthropic-beta: managed-agents-2026-04-01`. Sunniva receives a `BetaManagedAgentsCredential` object, which never includes sensitive fields.